A vice president on an investment banking deal team is skeptical of software demos built on toy inputs. Before he spends time evaluating anything, he wants to watch an AI system carry a realistic finance task from start to finish using the kind of documents his team handles.

The on-demand Anthropic webinar "Claude for Financial Services: Putting agents to work" includes a working demo of Claude agents on representative financial services workflows. The demo covers both deal-side and operations workflows, so it speaks to his side of the business as well as the back office. Each workflow is run end to end on the documents and data those workflows actually use, which is what he asked to see. He can watch the session on claude.com and compare the demonstrated workflows with his team's own.